Some Model Context Protocol (MCP) ideas land in an area with no working group to sponsor a Specification Enhancement Proposal (SEP). Where an interest group owns the area, the normal path is for it to start a working group, which then sponsors the SEP; the interest group's own contribution is helping to frame the problem. Where no working or interest group exists, the person with the idea proposes a new working group and can look for members through a Discord thread in `#general`. Both cases use the forming-a-group process.